# Decision guide: Windows app or Linux version under WSL for Claude Science

The standalone Claude Science app has closed (access ended December 16, 2026; January 8, 2027 for Enterprise). On a Windows computer it could run in two ways: as the Windows app, which doesn't need WSL, or as the Linux command-line version under Windows Subsystem for Linux.

**The Windows app has these limits:**

- Claude runs shell commands with PowerShell. Command Prompt scripts, git inside cells, and folder changes in PowerShell need a one-time Windows permission, approved with an administrator's password if you aren't one. Declining leaves those features off, while Python and R cells still work. **Ask Windows now** under **Settings** > **Permissions** grants it later.
- Folder grants cover local NTFS or ReFS drives only. Files on network shares, mapped network drives, or FAT or exFAT drives must be copied to a local folder or attached in the chat, and a whole drive like `D:\` can't be granted.
- Custom connectors that run a local command start with `npx`, `node`, `python`, or a program's full path. Launching through `npm` or a `.cmd`, `.bat`, or `.ps1` file isn't supported.
- **Settings** > **Compute** has no **Model endpoints** section (NVIDIA BioNeMo NIM).

**The WSL route suits people who want a Linux environment.** It requires WSL 2, not WSL 1, and Ubuntu 24.04 or later with the Linux version already installed:

```bash
claude-science serve --port 8765 --no-browser
```

Open the printed link, which starts with `http://127.0.0.1:8765`, in a Windows browser. Projects created there stay in WSL, and the Windows app keeps its own. SSH settings come from Ubuntu's `~/.ssh` rather than from Windows, so a host's entry and key file have to be copied over and given `chmod 600`.